# Triage handbook: acting on an open Claude Security finding

An open finding in Claude Security, available in beta to Enterprise plans, can be handled in several places. The right one depends on whether the finding is valid and on where you work.

**The vulnerability is real.** Click "Fix" on the finding, which opens Claude Code to repair that one vulnerability. Users without Claude Code in the cloud copy a prompt into their own Claude Code. Once the code behind the finding changes, Claude checks it again and marks it fixed when the check confirms the repair. Marking it fixed manually in the UI is always possible too.

**The attack isn't possible where you run the code.** Claude derives the project's threat model, its basis for flagging and rating issues, from the code alone, so deployment details and company-accepted patterns may be missing. Say in the project's chat why the finding is mistaken, and request an update to the threat model.

**You are working in Claude or Claude Code.** The Claude Security connector (MCP) lets either one list and read your projects and findings. On your request, it can resolve a finding or reopen one.

**Your tooling should do it.** The Claude Security API also lists, reads, resolves and reopens findings, lists and reads projects, and creates and manages projects and their repositories. It needs a personal access token, created under Claude Security settings, which carries exactly your own visibility and permissions.

Teams that track work elsewhere can export findings to their own tracking and notification systems by the API, the connector, or webhooks.